The `stakeholder-summary` skill, in the commercial-legal plugin of Anthropic's claude-for-legal repository, has a word-count carve-out. Its escalation reconciliation block, which reports how many of the approvers named in a contract review have been routed, is exempt from the 200-word cap. The skill's reasoning is that "the reconciliation is housekeeping, not narrative." The exemption covers only that block, and length-cap discipline on the summary body stays in force.